A 400 from Claude Opus 5 on a request that sets effort to `xhigh` or `max` can come from trying to switch thinking off in the same call. Those two effort levels can't be paired with disabled thinking on that model. Either keep `output_config.effort` at `high` or below, or remove the conflicting argument, which in the Ruby SDK for the Claude API reads:

```ruby
thinking: { type: "disabled" }
```